Ingrid is a QA tester writing offline tests for an app that checks which organization its Anthropic key belongs to. Her tests cannot reach the network, so she needs a fake reply that has the same shape as a real successful one.

The app calls the Claude API's Get Current Organization endpoint, `GET /v1/organizations/me`. On success, the endpoint answers with status 200 and a JSON object like this:

```json
{
  "id": "12345678-1234-5678-1234-567812345678",
  "name": "Organization Name",
  "type": "organization"
}
```

This is an `OrganizationInfo` object. Ingrid can use it as her fixture, paired with a 200 status. For other test cases she may change `name` to a different string and `id` to a different UUID string, while `type` stays `"organization"`, because that field always has that value.